A lead at a game studio wants everyone who clones the engine repository to get second opinions from the same model, and he isn't sure what value to write or which file accepts it.

The Claude Code key is `advisorModel`, which names the model that answers when Claude calls the advisor tool. It works in user, project, local or managed settings, so the project's `.claude/settings.json` is a valid home:

```json
{
  "advisorModel": "opus"
}
```

The value is a string. The aliases `"fable"`, `"opus"` and `"sonnet"` each resolve to Claude Code's current default version of that family, while a full ID such as `"claude-opus-5-5"` names one model. The advisor must be at least as capable as the main model, and `"fable"` requires Fable access. The advisor is deprecated and turns off starting in January 2027.